**Context files read before Sections 8-11**

`waypoints/02_protocol_foundation.md` and `waypoints/03_protocol_intervention.md` are the earlier protocol files that the clinical-trial-protocol skill (Anthropic's anthropics/healthcare repository) has Claude read before writing Sections 8-11. They supply existing context, especially the study design, endpoints, population and Schedule of Activities. Claude also reads the protocol template with a focus on Sections 8-11, and it internalizes the skill's quality principles: "comprehensive over brief, specific over generic."